**Why an SSH task in Claude Desktop didn't finish while you were away**

A task on a remote machine can pause or halt during the time that Claude Desktop is disconnected from its SSH session. One possible cause is that Claude is waiting on you for an approval or for the answer to a question. A second is that Claude Code's sign-in on the remote machine ran out. After a sign-in expires, the task either holds until Desktop is connected again or ends with the message `Claude Code on <host> stopped when its sign-in ended`.